Jessica Zoob is Chief Executive Officer of Morgan Stanley Fund Services, the Morgan Stanley business that runs back-office operations for hedge funds. Speaking about its Claude-powered agents in an Anthropic article dated December 18, 2026, she set out the goal this way: "Our ambition is to agentify the business, not just automate individual tasks." The business was then embedding agents powered by Claude Opus 5.5.